A Git repository, standard directory structures, and engineers as the main people contributing code together make up what Anthropic calls a conventional software engineering environment. Most large codebases match that description, by Anthropic's account in an article dated May 14, 2026. The tool Anthropic says is designed around this kind of environment is Claude Code.